# Briefing: Where the ip-legal Plugin Looks Up a C&D Recipient

**Subject.** This briefing covers the research sources named in the `cease-desist` skill of the `ip-legal` plugin, in Anthropic's `claude-for-legal` repository. The skill requires diligence on the recipient of a cease-and-desist (C&D) letter before the letter is drafted.

**Who the recipient is.** USPTO / EUIPO ownership records, a state Secretary of State business search and any public company filings supply the exact corporate name, the state or country of formation, the registered agent and `d/b/a` aliases. Where the origin of a detail is unconfirmed, the skill attaches the flag `[SME VERIFY]`.

**How large it is.** Approximate headcount, revenue band if publicly known, funding for a startup and the parent company of a subsidiary are drawn from public material: LinkedIn headcount, press, Crunchbase and SEC filings. When those do not reveal the size, Claude is told to flag that honestly.

**What it owns.** A quick USPTO TESS / TSDR search covers both the accused entity and its affiliates. The question is whether they hold registered marks, patents or copyrights in adjacent classes. The skill reasons that a counterparty with its own portfolio is likelier to grasp the posture, assert its rights in return and file a declaratory-judgment (DJ) action.

**How it has litigated.** PACER / Court Listener get a quick pass for prior IP litigation, with the counterparty on either side of the case. In the skill's view a repeat litigant, or a party quick to file for declaratory judgment, alters the calculus. Earlier C&D campaigns in the industry are also flagged.

**Who represents it.** The skill looks for known outside IP counsel, including the firm and the lead partner if prior filings identify one. An empty result is informative, since "no counsel on file" is itself a data point.